Lena leaves Claude Code working on her desktop and wants to follow along from another device while she eats lunch. Her project has some very long files, and she is curious what gets uploaded when Claude alters three lines in one of them.

Remote Control is the Claude Code feature that shows a session on a user's other devices. Claude Code 2.1.359 (January 5, 2027) changed what it sends for edits: it began uploading an edit's diff, meaning the record of what changed, without a whole copy of the file. For Lena's three-line edit, the diff goes up and the full file does not.

The release also adjusted the `claude remote-control` command, which stopped attaching a whole-file git diff for git-ignored files. If Claude edits a file that git ignores in her project, no such whole-file diff is attached.